Before a planned migration of the company's single sign-on system, identity engineer Noor lists which tools connected to Claude depend on it. Her draft script also assumes that any tool with a listed mode has automatic sign-in switched on.

She should read `managed_auth_mode` on `mcp_server_managed_auth_updated` activities from the Compliance API (`GET /v1/compliance/activities`). For an MCP server's enterprise managed authorization (auto-connect), it says who issues the identity assertion presented on members' behalf. The value "claude" (Claude-issued auth) means Claude, and "sso" (IdP-managed auth) means the organization's identity provider, so the "sso" servers belong on her list.

Her assumption needs fixing, though. The mode is recorded whenever managed authorization settings exist, whether or not managed authorization is enabled; `managed_auth_enabled` reports that. The mode is null when the server has no such settings after the change.